Test results puzzle a developer at a ski resort operator. His request to keep Claude continuously reading succeeds on the lift-status channel, which has had that behavior all winter, and fails with `400` on the rentals channel.

He is sending `{"type": "always_awake"}` as `reply_mode` in the Claude Tag API, a beta for Claude Enterprise organizations only (header `experimental-claude-tag-2026-10-21`). This mode acts like `automatic`, except that Claude doesn't stop reading the channel on its own. It might not be available in a given channel. The `thread` mode has a similar limit: it might be unavailable to the organization or to the channel.

Sending either mode where it isn't available returns `400`, unless the channel already stores that mode. Success on the lift-status channel therefore proves little about availability, and his code should handle a refusal for each channel separately.